# Federation rules in the Claude API: from external identity to workspace token

Workload identity federation in the Claude API is built on federation rules. A federation rule, which appears in the beta API as a `BetaFederationRule` object, is an authorization rule that binds an external OIDC identity to Anthropic. At token exchange, the rule evaluates its match conditions and mints an OAuth access token for the target it resolves.

Two nested objects carry those halves of the rule. In the example rule that the Archive Federation Rule endpoint returns, `match` holds `audience`, `claims`, `condition` and `subject_prefix`. The `target` object holds a `type` of `service_account`, a `service_account_id` such as `svac_01SDCCSbTxrXDpWc1phhtcfK`, and a `service_account_name`.

Every token that a rule mints is scoped to exactly one workspace in which the rule is enabled. If the rule is enabled in more than one workspace, the caller picks the workspace at exchange time.

Whether the target must belong to that workspace depends on how the rule was enabled. Rules enabled through `workspace_ids` or `applies_to_all_workspaces` require the target service account to be a member of the workspace. The service account counts as a member of the default workspace implicitly. A rule that carries nothing but the legacy `workspace_id` binding does not enforce the membership requirement.

Archiving ends a rule's ability to mint tokens. From the moment it is archived, token exchange through the rule stops. Tokens that the rule issued earlier are unaffected and stay valid until they expire.